**Q: I came across a Confluence plugin in one of Anthropic's GitHub repos. Does it come with any documentation of the Confluence API itself?**

It does. The repository is `anthropics/claude-tag-plugins`, which holds plugins that connect the @claude agent to common SaaS services, one plugin per service. Its `confluence` plugin includes a skill named `confluence-api`, and that skill's reference file, `references/api.md`, documents Confluence Cloud REST API endpoints.

The file covers pages, body formats, spaces, blog posts, comments, attachments, labels, versions and content properties. It also has parts on CQL search, content conversion, storage format macros, users and groups, and space permissions. The full path in the repository is `confluence/skills/confluence-api/references/api.md`.